**Added `audience` to my Anthropic federation rule. Am I done, or does the Kubernetes manifest change too?**

Both sides need it, with identical values. For Workload Identity Federation (WIF) on Kubernetes, always require `audience` on the rule, and have the pod request a token for that same audience.

In the rule:

```json
"match": {
  "subject_prefix": "system:serviceaccount:inference:inference-worker",
  "audience": "https://api.anthropic.com"
}
```

In the pod's projected volume:

```yaml
- serviceAccountToken:
    audience: https://api.anthropic.com
    expirationSeconds: 600
    path: token
```

The token issued to this pod carries `aud: ["https://api.anthropic.com"]`, which satisfies the rule. The cluster's default-audience tokens, which every pod already has projected, are rejected by Anthropic once the pair is in place.